**Does Claude Tag build up a personal memory of me that follows me around Slack?**

No, it works by place. Claude Tag, Claude in your team's Slack channels, ties memory to channels the same way it ties access to them, and that memory accumulates for the team, not for any individual.

Every channel, public or private, has its own notes, and Claude reads them while working in that channel. If your team teaches Claude something in `#platform-eng` and it saves that to the channel's notes, Claude draws on it there whoever is asking. Workspace notes, which Claude can save from a public channel, are what it reads in every channel.